**Q: Claude Code in my terminal won't send messages on our Claude for Government account. Minimum version?**

The minimum is 2.1.308. Claude for Government release 2026.11.12.1 set that as the lowest version of the Claude Code command-line tool that the gateway accepts, and it listed the change as breaking. Members on an older version can't send messages until they update the tool. There is one exception: sessions signed in through Claude Desktop aren't blocked by this minimum. Check which version of the command-line tool you have, and if it is older than 2.1.308 and your session isn't signed in through Claude Desktop, update it.